**We run a custom connector on an Enterprise plan. What determines whether its skills get security-scanned before loading in Claude Code?**

An organization setting does. Anthropic scans MCP skills from custom connectors only while your Enterprise organization keeps security scanning turned on in the **Policy** tab or page of **Organization settings**. The setting is named either **Plugin security scanning** or **Skill and plugin security scanning**.

While it's on, a skill version loads only after its scan finishes, and a version that fails the scan is blocked. Some organizations are handled differently, including those with zero data retention or customer-managed encryption keys: their connector skills load without a scan after an Owner turns on **Skills over MCP**.